A museum's audio-guide team shares a runbook for looking at messages that Anthropic flags. It covers signing in with the CLI and reading the message, then stops. One teammate has an everyday CLI profile, and a new hire has never set up any other.

The runbook needs a cleanup step, because on Claude Platform the sign-in for the beta Safety Cases API leaves `flagged-messages` as the active profile, and its token fails for every request other than a flagged-message read. The step depends on what else is on the computer.

The teammate with another profile logs out of this one and then switches back to the previous CLI profile:

```bash
ant auth logout --profile flagged-messages
```

The new hire has no profile to return to, so the command to run instead is:

```bash
ant auth logout --all
```